Four housing designs are being compared for a heat-sensitive enclosure, and the thermal engineer notices that nobody ever rated the fourth design for serviceability. She wonders whether a zero or an average of the others would do. The trade-study-report skill in the Claude for Manufacturing plugin requires every option to be scored against every criterion, and it treats an empty cell as a gap, not a zero. Claude is told to report which option and which criterion are missing, here the fourth design and serviceability, and never to impute a value to fill the cell. The skill explains why: once a filled-in guess sits in the table, it is indistinguishable from a real score, and it will be weighted and ranked exactly like one.